Complex engineering tasks that would take hours or days are work that Claude handles, Anthropic says, crediting top-tier performance on code, math, and reasoning. Collaboration between humans and agents is another stated strength: strong reasoning plus conversational quality, in Anthropic's account, make Claude built for agentic workflows. These two claims, which name no particular Claude version, describe the coding and AI agents use cases on Anthropic's Claude on Google Cloud page.